**`ant files upload` and its `--file` argument**

`ant files upload` is the upload command of `ant`, the command-line tool for the Claude API. Its `--file` flag names the file to upload with an ordinary path and no prefix:

```bash
ant files upload --file ./report.pdf
```

Other `ant` flags that take a file path accept a bare path in the same way. The quoted `@` form, as in `"@./prompts/researcher.txt"`, serves another purpose: it copies a file's contents into a field of the request body.